A downstream-stall row appears in the correlation table of the example merge-queue reference, fictional content in Anthropic's On-Call Kit (anthropics/oncall-kit). It applies when the queue drains but the target branch doesn't advance, and the failing part is the post-merge pipeline rather than the queue. The usual meaning is that "the queue did its job; the stall is downstream." The next step is to investigate the target branch's pipeline as its own incident. The row cites one fictional incident, INC-130.